**Allowing plugin suggestions from organization marketplaces**

Claude Code can suggest plugins through context-aware tips. Admins who wanted plugins from their organization's marketplaces to be eligible for such suggestions gained a way to allowlist those marketplaces in version 2.1.152 (May 27, 2026). The allowlist took the form of a managed setting called `pluginSuggestionMarketplaces`.